SEP-2484, the Model Context Protocol (MCP) Process proposal created on 2026-03-27, considered requiring conformance tests inside the SEP pull request itself and rejected the idea. Proposals and conformance tests go through two independent review processes, each with different maintainers and its own CI, and a shared pull request would couple them. Under the accepted design, the conformance scenario is merged into the conformance repository through that repository's normal PR review, before an in-scope Standards Track SEP is marked `Final`.